**`reloadPlugins()` and `/reload-plugins` in the Claude Agent SDK**

`reloadPlugins()` is a method on the `Query` object of the TypeScript Claude Agent SDK, the object that `query()` returns. Calling it applies changes made to a plugin's skills, commands, agents or hooks without starting a new session. No equivalent method exists in the Python Agent SDK. A Python application sends the following text as a prompt in the session instead:

```text
/reload-plugins
```